Earlier thinking in a Claude conversation is visible when that conversation gets summarized, along with every other part of the history in the request. Supplying a custom prompt through `instructions` doesn't change that scope, and neither does leaving `instructions` out. Summarizing brings no exemption from safeguards either: those applied to your ordinary requests apply equally here. This describes the summarization call of on-demand compaction, the beta Claude API feature enabled by the `compact-2026-09-04` header and the `compaction` parameter.